Signature verification is the first of two safeguards for webhook monitoring in Claude Managed Agents (beta): verify the signature on each delivery you receive. The second safeguard covers deliveries that you never see. Because a webhook delivery can be missed, also list your sessions on a schedule and check the ones that are idle. Webhooks such as `session.status_idled` give you notice, and the scheduled listing catches what slipped past.